**Code review: a TypeScript cost dashboard for Claude models**

The submitted change prices prompt cache reads for three Claude models, in dollars per million tokens (MTok):

```typescript
const inputPerMTok = { "Opus 4.8": 5, "Fable 5.2": 8, "Sonnet 5.6": 2 };
const cacheReadPerMTok = (m: keyof typeof inputPerMTok) =>
  inputPerMTok[m] * 0.10;
```

**Blocking: the flat `0.10`.** It is correct for Claude Opus 4.8, where a read costs $0.50 / MTok, and wrong for the other two. The ratio is 2.5% of base input on Claude Fable 5.2, Claude Fable 5.1, Claude Mythos 5.2 and Claude Mythos 5.1. It is 5% on Claude Sonnet 5.6, Claude Sonnet 5.5, Claude Opus 5.6 and Claude Opus 5.5. The 10% figure applies only outside these exceptions. The function reports $0.80 for Claude Fable 5.2 where $0.20 is right, and $0.20 for Claude Sonnet 5.6 where $0.10 is right.

```typescript
const readRatio = { "Opus 4.8": 0.10, "Fable 5.2": 0.025, "Sonnet 5.6": 0.05 };
```

**Missing: cache writes.** Claude Opus 4.8 charges $6.25 / MTok for a 5-minute write and $10 / MTok for a 1-hour write.

**Missing: output prices.** Add $25 for Claude Opus 4.8, $40 for Claude Fable 5.2 and $10 for Claude Sonnet 5.6. If Claude Haiku 5.5 joins the dashboard, label its $0.10 / $0.50 input / output rates as "from" prices.

**Suggestion: descriptive columns.** Claude Fable 5.2, Claude Sonnet 5.6 and Claude Haiku 5.5 all have 1M context and 128K max output. Default effort is `high` on Claude Fable 5.2 and `medium` on the other two. Adaptive thinking is always on for Claude Fable 5.2 and Claude Sonnet 5.6, while Claude Haiku 5.5 has adaptive thinking without that qualifier. Reliable knowledge cutoffs are October 2026 for Claude Sonnet 5.6 and June 2026 for the other two.